Hana is writing a chat widget for a library's research desk. Her widget currently dumps raw JSON on screen because she hasn't worked out where the agent's words are.

Her backend is the server from the Claude Cookbook notebook "Hosting your agent" (May 22, 2026), which streams Claude Agent SDK messages as JSON. The agent's reply arrives as an `AssistantMessage` with these fields:

- `content`, a list of blocks
- `model`, which was `claude-sonnet-4-6` in the notebook's run
- `parent_tool_use_id`, which was `null` there
- `error`, also `null` there
- `usage`, the token counts

Because `content` is a list rather than a string, Hana has to go through its blocks and read the `text` field of the block holding the reply. Not every block has one: the notebook's stream also showed a block with a `thinking` field and tool-call blocks with `name` and `input`.